**How to register GitHub Actions as a federation issuer in the Claude API**

Workload identity federation (WIF) starts with telling Anthropic which external OIDC identity provider your organization trusts. That record is a federation issuer, and you create one with `POST /v1/organizations/federation_issuers`. These steps register GitHub Actions.

1. Obtain an OAuth access token with the `org:admin` scope, either from `ant auth login --scope org:admin` or from a workload identity federation rule. An Admin API key will not work, because this endpoint does not accept one.
2. Choose the two body values. For GitHub Actions, `issuer_url` is `https://token.actions.githubusercontent.com`, the `iss` claim that incoming JWTs must match exactly. The `name` is a slug of lowercase letters, digits and hyphens, here `github-actions`.
3. Send the request with three headers: `Content-Type: application/json`, `anthropic-version: 2026-10-21` and `Authorization: Bearer` followed by the token.

```bash
curl https://api.anthropic.com/v1/organizations/federation_issuers \
    -H 'Content-Type: application/json' \
    -H 'anthropic-version: 2026-10-21' \
    -H "Authorization: Bearer $ANTHROPIC_API_KEY" \
    -d '{
          "issuer_url": "https://token.actions.githubusercontent.com",
          "name": "github-actions"
        }'
```

The shell variable is called `ANTHROPIC_API_KEY`, but the value it carries here must be the `org:admin` OAuth access token from step 1.

4. Confirm the result. Success is HTTP 200 with a JSON object whose `type` is `"federation_issuer"`. Its `id` is a tagged ID, for example `fdis_01SDCCSbTxrXDpWc1phhtcfK`, which starts with `fdis_`.

Names are unique within an organization, so running the same command a second time returns 409.